**Q: I'd like to see a Claude Managed Agents example that carries a GitHub issue all the way to a merge. I figure the main walkthrough runs against a live repository, so I'd have to set one up first?**

It doesn't. `CMA_orchestrate_issue_to_pr.ipynb`, in the anthropics/claude-cookbooks repository, runs its issue → fix → PR → CI → review → merge workflow through a mock `gh` CLI. The notebook teaches multi-turn steering of the agent and mid-chain recovery, with the agent recovering from both a CI failure and a review comment.

A real repository comes in only through a sidebar, which shows how to swap the file mount for a `github_repository` resource. That sidebar needs `GITHUB_TOKEN` set; a fine-grained personal access token with public-repo read is enough.